**Decision guide: which skill of Conversations & SMS for GoHighLevel fits the request?**

The MakeBox plugin Conversations & SMS for GoHighLevel divides its work among skills, each with a description of the requests that it serves. The questions below separate four of them.

**Is the request about understanding one customer's history?**
Choose summarize-conversation. It takes an entire GoHighLevel conversation with a customer, including SMS, email, chat and calls, and reports what that customer wants, what was promised and what remains open. A request to catch up on a message thread belongs here.

**Is the request about all messages in a span of time?**
Choose export-messages. Its unit is a period rather than a single thread: it reads all GoHighLevel messages of that period and turns them into a table, numbers and topics for review. It applies when someone asks to export or download messages, SMS or emails.

**Is the request about a message that should go out later?**
Choose schedule-message. It sets one GoHighLevel SMS or email for a later date and time, as when someone says "send this tomorrow." The same skill shows which scheduled messages wait for a person, and it cancels them, after approval.

**Is the request about something other than conversations?**
Choose more-gohighlevel-tools. This skill reads or changes any part of GoHighLevel outside conversations, and it shows everything that MakeBox can do there. Its description sets the condition for its use: "Use when no other installed skill fits, always before the first tool call."